No change goes through until the user approves it, according to the Claude marketplace listing of one advertising plugin. Under that rule, the listing says, Markifact handles the building of campaigns and ads, the management of budgets, bids, keywords and audiences, and PPC and paid social reports and audits on all of its supported ad platforms. The plugin that offers this is Ads by Markifact.